Before the quarterly staff meeting, a training coordinator at a regional bank is asked how far employees have come in the courses on Claude that they signed up for. Emailing everyone for an update would take her a week.

The beta Claude API can supply this through List Academy Enrollments:

```
GET /v1/organizations/academy/enrollments
```

The endpoint lists the Academy Enrollments of the organization's members. An Academy Enrollment shows one member's progress in one Claude Academy course, so the unit of the list is a pairing of a person and a course, not a person alone. To report on a single employee, the coordinator reads the enrollments that belong to that member. To report on a single Claude Academy course, she reads the enrollments for that course and compares the progress that each one shows.